`CMA_EGRESS__ALLOWED_HOSTNAMES` and `COMPOSE_FILE` are the two `.env` lines that turn on the egress gateway, the proxy between sandboxes and the internet, in the self-hosted Claude Managed Agents Docker Compose stack. The first lists the hosts that the gateway connects to, separated by commas. The second loads the gateway's Compose file. Run these commands from the directory that holds `docker-compose.yml`:

```bash
echo 'CMA_EGRESS__ALLOWED_HOSTNAMES=api.github.com' >> .env
echo 'COMPOSE_FILE=docker-compose.yml:docker-compose.egress.yml' >> .env
docker compose up --build -d
```